A university IT team keeps a spreadsheet recording which teams in its Claude Enterprise organization were set up by hand and which arrived from the campus login directory. The spreadsheet keeps going stale, and a developer wants the access dashboard to work this out for itself.

The Admin API already records the origin. Groups, which connect members to custom roles, each carry a `source_type` field with one of two values. The value `direct` marks a group created in claude.ai. The value `scim` marks a group provisioned by the organization's identity provider.

The dashboard calls `GET /v1/organizations/rbac_groups` with an Enterprise Admin API key that has the `read:rbac_groups` scope, then sorts the results into two columns by `source_type`. One group can be checked through `GET /v1/organizations/rbac_groups/{rbac_group_id}`. These group endpoints exist only for Claude Enterprise and are not available to Claude Console organizations.